A Claude Sonnet 4.6 request that must always end in a tool call cannot also use a manual thinking budget. When `thinking` has `type: "enabled"`, the Claude API supports just two tool-choice settings: the default `tool_choice: {"type": "auto"}` and `tool_choice: {"type": "none"}`. Neither forces a tool. This is the tool choice limitation of manual extended thinking, the legacy mechanism built around `budget_tokens`. Adaptive thinking follows a different rule and accepts forced tool use except on certain models.